**A value that looks clean but isn't accepted**

Nothing visible may be wrong with a string and the Claude Admin API can still refuse it as a project tag value. A zero-width space pasted in with the text is enough, and so is the joiner hidden inside a combined emoji. A tab or a line break carried over from an exported file has the same result. The beta project tag endpoints ban control characters and invisible characters from values.